Node.js 18 or a newer release is what a developer should check for before building AI agents in TypeScript with Claude Code's capabilities. That value, written as "Node.js 18+", is the version Anthropic lists for the npm package `@anthropic-ai/claude-agent-sdk`, which is the TypeScript edition of the Claude Agent SDK.